**`tool_use_id` ties a result to Claude's call**

`tool_use_id` in a Claude API `tool_result` block repeats the `id` of the `tool_use` block it answers. With thinking, the request lists the question, the whole assistant message, and then the result. The `thinking` block is included with its `signature` even though its text is empty. The tool runner returns these blocks for you.

```json
{
  "messages": [
    { "role": "user", "content": "What's the weather in Paris?" },
    {
      "role": "assistant",
      "content": [
        { "type": "thinking", "thinking": "", "signature": "EqMBCkYICxIM..." },
        {
          "type": "tool_use",
          "id": "toolu_01CswdEQBMshySk6Y9DFKrfq",
          "name": "get_weather",
          "input": { "location": "Paris" }
        }
      ]
    },
    {
      "role": "user",
      "content": [
        {
          "type": "tool_result",
          "tool_use_id": "toolu_01CswdEQBMshySk6Y9DFKrfq",
          "content": "20°C, sunny"
        }
      ]
    }
  ]
}
```